`/oauth/authorize`, a route in the Linear × Claude Managed Agents quickstart from anthropics/claude-quickstarts, has no login in front of it. Every mention from an installed Linear workspace runs a session on the operator's Anthropic credentials. Because of these two facts, the first Linear workspace to install owns the bridge, and installs coming from any other workspace are refused and revoked.